Two services at Ingrid's architecture firm run on the TypeScript Agent SDK and share one logger for refused tool calls. The first logs only some refusals and the second logs none, which makes her suspect the logger.

The difference comes from how each service handles permission prompts. The logger listens for `SDKPermissionDeniedMessage` (`subtype: "permission_denied"`), whose coverage depends on configuration.

The first service passes a `canUseTool` callback and keeps the default `permissionPrompts: 'host'`. Prompts go to the callback, and the event reports the denials that Claude Code decides on its own without calling it. Ingrid can log the callback's own refusals inside the callback.

The second service names an MCP prompt tool in `permissionPromptToolName`. In that setup the event, by default, doesn't report denied tool calls.

For a dependable list in either service, she should read `permission_denials` on the result message, since the event is best-effort.